Switching a tool-using application from one Claude model to another, say from `claude-opus-4-6` to `claude-fable-5-2`, does not cost it early delivery of tool arguments. Every model can send a tool's input to the client as it is generated, with no server-side buffering and no JSON validation, although the fragments may then add up to incomplete or invalid JSON. This capability is fine-grained tool streaming, enabled by setting `eager_input_streaming` to `true` on a user-defined tool in a streaming request.